OpusClip's B2B revenue team has ten people, and Anthropic's case study of the AI video clipping company reports that six months before the study, none of them had written production code. By the time of the study, the team was using Claude Code to build and maintain three kinds of tooling for itself: call intelligence, renewal automation, and customer dashboards.